A developer who wants Zoom Video SDK cloud recordings to land in their own Amazon S3 bucket, without first fetching them from Zoom, can have Zoom upload the .mp4, .m4a and .txt files there directly. Zoom gets into the bucket through an IAM role or an AWS access key. The feature that does this is called Bring Your Own Storage, or BYOS, and the Zoom plugin for Claude, kept under partner-built in the GitHub repository anthropics/knowledge-work-plugins, documents it among its use cases.